# How to Gather Session Learnings with `/revise-claude-md`

The `/revise-claude-md` slash command belongs to the claude-md-management plugin in Anthropic's claude-plugins-official repository on GitHub. Its description reads "Update CLAUDE.md with learnings from this session". When it runs, Claude reviews the session for what it learned about using Claude Code in the codebase, so that later sessions can start with better context. This guide covers the opening part of that work.

**Start the command.** At the end of a session, type:

```
/revise-claude-md
```

**Let Claude reflect.** Claude first asks itself what missing context would have let it work more effectively. The command gives it five places to look:

- Bash commands that were used or discovered
- Code style patterns that were followed
- Testing approaches that worked
- Quirks of the environment or configuration
- Warnings or gotchas that came up

**Locate the memory files.** Next comes a search for the files that could hold the new notes:

```bash
find . -name "CLAUDE.md" -o -name ".claude.local.md" 2>/dev/null | head -20
```

Starting from the current directory, this matches either filename, discards error messages, and keeps the first 20 results.

**Choose a destination.** For each lesson, Claude decides which kind of file should receive it. `CLAUDE.md` is checked into git, so it holds content shared with the whole team. `.claude.local.md` is gitignored, meaning git does not track it, so it holds personal notes that stay local.